**Q: I want a GitHub push to kick off an agent run. I assume that's what Managed Agents webhooks are for, so where do I enter the GitHub hook, and what format does Anthropic expect?**

The direction is the other way around. Managed Agents webhooks are notifications that Anthropic sends to you about session and vault state. They don't receive events from GitHub or any other third party.

To start a session from a push, write a handler on your own server that receives GitHub's webhook and calls `sessions.create()`. That handler is ordinary application code, and no Anthropic-specific wire format applies to the request that GitHub sends it. A Managed Agents webhook can cover the later step: subscribe an endpoint to `session.status_idled` and Anthropic notifies you when the session goes idle.